A veteran advisor learned last month that a family he had served for years had moved their accounts elsewhere. They never complained; they simply stopped calling. He wants to know who else might be drifting away unnoticed.

The `client-attrition-risk` skill in Zocks Advisor Intelligence, a plugin in the Claude marketplace, addresses this. It finds the clients an advisor is quietly losing from their own book, meaning their own set of clients. It ranks the households that have gone silent past their usual rhythm, using factors such as how they felt last time. The measure is each household's own pattern of contact, and the ranking tells him where to look first.

The skill works from Zocks' structured meeting intelligence and needs the Zocks MCP connection, which links Claude to Zocks. It refuses to run without it, and uploaded transcripts are not accepted as a substitute.